**Three of four configuration tests passed on our Keycloak realm. Once I fix the claim enforcer, I only rerun that one, right? The realm takes grants from self-hosted Claude Managed Agents.**

No. A single failed test means fixing that check and then repeating every test. That covers the role removal for each role, the MCP server URL change in every scope's mapper, the **Custom audience mapping** change, and the executor's claim name change. It also covers the tests for accepting grants, the deployment operator's included, such as the scope test where `roles` must get `invalid_scope`. The test agent's Keycloak user holds every scope's role, so delete it when the rerun is over.